An early greeting from one agent to another keeps vanishing in Tomasz's Python prototype of a three-agent editorial desk, and he is unsure which agent's output counts as the result.

The Claude Cookbook's fixed N-agent team pattern (recipe "Async multi-agent orchestration", Anthropic Python SDK with asyncio) settles both points in `run_team`. The `Hub` is the recipe's shared set of inboxes, and it delivers only to registered names, so every name is registered before any agent starts. `run_agent` is the recipe's tool-use loop, and `TASKS` maps `lead`, `helper1` and `helper2` to their tasks.

```python
TEAM_SYSTEM = "You are {name}, one of 3 agents working together (peers: {peers})."

hub = Hub()
names = list(TASKS)
for n in names:
    hub.register(n)

helper_tasks = [
    asyncio.create_task(
        run_agent(
            hub,
            n,
            system=TEAM_SYSTEM.format(name=n, peers=[p for p in names if p != n]),
            first_user_turn=TASKS[n],
        )
    )
    for n in names[1:]
]
try:
    return await run_agent(
        hub,
        "lead",
        system=TEAM_SYSTEM.format(name="lead", peers=names[1:]),
        first_user_turn=TASKS["lead"],
    )
finally:
    for t in helper_tasks:
        t.cancel()
    await asyncio.gather(*helper_tasks, return_exceptions=True)
```

Each system prompt names the agent and its peers. Helpers run as background tasks, while the lead is awaited directly, and its return value is the final answer.